# Decision guide: which Claude Code sessions can send an idle notice

An idle notice is a one-time signal that another session has exited or finished a turn with nothing queued. Claude requests it with the `notify_when_idle` input of `SendMessage` (Claude Code v2.1.236 or later in both sessions). The `/list-agents` command shows the sessions Claude can reach, but only one kind of row is a valid target for a notice.

| Row in `/list-agents` | When it is listed | Idle notice allowed |
| :- | :- | :- |
| Subagent | It runs inside the current session | No |
| Teammate | It belongs to this session's own agent team | No |
| Other local session, including a background session | It runs on this machine and binds an inbox socket | Yes |
| Cloud session | This session is connected to Remote Control | No |
| Session on another machine, labeled `Remote Control` | This session is connected to Remote Control; the status is `offline` if that session's connection dropped | No |

The requester is restricted as well: only the Claude in your main conversation may subscribe. When Claude asks for a notice from a target marked No, Claude Code rejects the whole call, and an attached message is rejected with it.

## Alone or with a message

For a valid local target, the subscription comes in two forms.

- **You only want to know when it finishes.** A standalone subscription starts no turn and spends no tokens in the watched session. If that session is idle already, the notice is sent immediately.
- **The session also needs to be told something.** With `notify_when_idle` attached to a message, Claude Code delivers the message first and sends the notice at a later point.